The Messages API agent loop is the pattern that Claude Managed Agents (beta) mostly replaces. This simplified Python version requests a response, saves it as an assistant message, exits on `end_turn`, and otherwise answers each `tool_use` block. Your code supplies `task`, `tools` and `execute_tool`.

```python
messages = [{"role": "user", "content": task}]
while True:
    response = client.messages.create(
        model="claude-opus-5-6",
        max_tokens=1024,
        messages=messages,
        tools=tools,
    )
    messages.append({"role": "assistant", "content": response.content})
    if response.stop_reason == "end_turn":
        break
    for block in response.content:
        if block.type == "tool_use":
            result = execute_tool(block.name, block.input)
            messages.append({"role": "user", "content": [
                {"type": "tool_result", "tool_use_id": block.id, "content": result}
            ]})
```